# How to clear permission errors when Claude Code starts

Claude Code can hit a permission problem at launch in two places: the working directory you started it from, and its private temp directory. Read the message to find out which one applies, then follow the matching steps.

## The message shows an error code for the current directory

A working directory that is unreadable for a reason other than deletion, a permissions change for instance, produces a line with the code in it: `Can't read the current directory (EACCES). Start Claude Code from a different directory.` Do as it says and run `claude` somewhere else.

## The code is `EPERM` on macOS

For a folder in `~/Desktop`, `~/Documents`, `~/Downloads` or iCloud Drive, `EPERM` usually means that macOS is keeping your terminal app out of that folder. The block isn't specific to Claude Code. Running `ls` there prints `Operation not permitted`, and adding `sudo` doesn't change the result.

1. Quit the terminal app with Cmd+Q.
2. Open it again, go back to the folder and run `claude`.
3. If `ls` still fails in that folder, open **System Settings > Privacy & Security > Files and Folders** and turn on the folder for your terminal app.
4. Reopen the terminal after changing the setting.

## The message says a temp directory `is not readable`

On macOS and Linux, Claude Code refuses a temp directory such as `/tmp/claude-501` when it can't read it. The directory's mode may have been altered, or a component of the path may deny search. Restore the mode on the directory that the error names:

```bash
chmod 0700 /tmp/claude-501
```

Removing that directory also works. Start Claude Code again after either step.